# How to cap what each run of a scheduled deployment can spend

This guide uses the Python SDK with Claude Managed Agents (beta, header `managed-agents-2026-04-01`). A scheduled deployment starts agent sessions on a cron schedule, and its optional `budget` object limits their cost. The object has the same shape as a session budget and is accepted when you create or update the deployment.

**1. Set the cap.** With `client` as your SDK client and `deployment` as an existing deployment:

```python
updated_deployment = client.beta.deployments.update(
    deployment.id,
    budget={
        "type": "limit",
        "max_list_cost": {"amount": "2000", "currency": "USD"},
    },
)
print(updated_deployment.budget.max_list_cost.amount)  # 2000
```

The amount is a string counted in cents, so `"2000"` means $20.

**2. Plan for a per-run limit.** Every session that the deployment starts receives its own copy of the cap. Nothing accumulates across runs, and each one can spend up to about $20 USD.

**3. Expect a pause at the cap.** When a session's own list cost reaches the cap, it pauses with `budget_reached`, as any budgeted session does.

**4. Change the cap when needed.** A new value affects only runs that start after the update. A session in progress keeps its original cap, and you change that one through the session itself.

**5. Remove the cap.** Send `"budget": null`, which in Python is written this way:

```python
client.beta.deployments.update(deployment.id, budget=None)
```

The equivalents include `budget: null` in TypeScript, `budget: nil` in Ruby, `.budget(Optional.empty())` in Java, `Budget = null` in C# and `--budget null` in the CLI. A deployment differs from a session here, because you can give it a budget again afterward.